**My handler for the text editor tool has an `undo_edit` branch. Does it carry over when I move from Claude Haiku 3 to Claude Haiku 5.5?**

That command isn't part of the version you're moving to. Code that uses the text editor tool and migrates from Claude Haiku 3.5 or Claude Haiku 3 to Claude Haiku 5.5 should switch to `text_editor_20250728`, and this version has no `undo_edit` command. Its tool name is `str_replace_based_edit_tool`. Update the version in your Messages API requests, confirm that the code dispatching tool calls matches on that name, and look through your prompts and application logic for anything that depends on `undo_edit` being available.